**When the feed leaves out a value the entry needs**

An Access Transparency event might arrive from the Claude Compliance API's Activity Feed lacking one of the keys that its entry in the beta transparency log must contain. The rebuilt entry, or leaf, keeps the key and sets it to `null`, exactly as it does when the feed serves an explicit `null`. Substituting `""` is wrong, since the empty string is distinct. This treatment covers `accessed_at`, `accessor_department`, `actor`, `created_at`, `id`, `organization_id`, `organization_uuid`, `reason_code`, `resource_details`, `type`, and `workspace_id`, listed here in sorted order. These are the 11 required fields of leaf versions `0x01` and `0x02`.